If a new tunnel shows up in the organization's default workspace after a Helm install with programmatic access, the MCP tunnel chart (Claude Platform research preview) created it. The chart's setup component, which runs during install, makes a tunnel in the workspace targeted by the Workload Identity Federation rule and saves its ID and domain in the `mcp-tunnel` Secret. The default workspace applies when `api.wif.workspaceId` is unset. The setting in `values.yaml` that triggers creation is an empty `tunnel.id`:

```yaml
tunnel:
  id: ""
```